"Still open or contested" is the part of the suggested Claude Cowork decision-log prompt that deals with unresolved points in a thread or email chain. Asking for it keeps the log entry from papering over disagreement. The team reading the entry can then see exactly which matters still need a call, alongside the decisions and owners.